"Give AI the context and goals it needs" is a part of the Claude Academy course AI Fluency for Scientists (beta). It starts from the course's observation that AIs tend to give generic answers unless they have context about the user's work. Learners see what an AI needs to know to be helpful and how to make that context persist between sessions. They finish with an AI that already knows their research, methods and goals.